A freelance test automation engineer has joined a client whose results are stored in TestDino. She wants her coding agent to reach those results and is looking for the shortest setup.

The quick start in the TestDino Plugins README uses a hosted remote MCP server, a service at a web address through which an AI agent reaches TestDino's tools. She adds this entry to her agent's MCP config:

```json
{
  "mcpServers": {
    "testdino": {
      "url": "https://mcp.testdino.com"
    }
  }
}
```

Two steps follow: she reloads the client, then starts a new chat. The new chat matters because some clients attach MCP tools only at chat creation, so a conversation that was already open may show no TestDino tools.